Midway through a framework migration run by an agent, a mobile game studio issues a new GitHub token, and the session still has the old one attached to its mounted repository. Claude Managed Agents (beta) lets the developer swap the token on the existing session. A mounted repository is a session resource with its own ID, so the PHP SDK steps are to list the session's resources, take the repository's ID and update it:

```php
$listed = $client->beta->sessions->resources->list($session->id);
$repoResourceId = $listed->data[0]->id;

$client->beta->sessions->resources->update(
    $repoResourceId,
    sessionID: $session->id,
    authorizationToken: 'ghp_your_new_github_token',
);
```

This example takes the first entry, which suits a session whose only resource is the repository; with several resources, the developer picks the right entry from `$listed->data`. The resource ID is the first argument, followed by the named arguments `sessionID` and `authorizationToken`.